A freelance data consultant serves three clients who each store their data somewhere different: one in Snowflake, one in BigQuery and one in PostgreSQL. All three run Apache Airflow. Before adding a tool to his Claude setup, he checks whether it will follow him from client to client.

The Astronomer Data Agents plugin, a data engineering toolkit for Apache Airflow and Astronomer, supports 25+ warehouse backends according to its listing in the Claude plugin marketplace. A warehouse backend is the database system that holds the tables. The listing names three of them as examples, Snowflake, BigQuery, and PostgreSQL, so each of his current clients uses a named system. It does not spell out the rest of the 25+.

Warehouse support matters for skills such as profiling warehouse tables, which the listing illustrates with the prompt "Profile the customers table and check data quality".